One sentence typed into a work order's text field can record what failed, what was done about it, and a root cause that keeps coming back. Its author is the technician who actually handled the machine, yet it is read once, by that same person, and never gathered together with other such records. On these grounds Anthropic's Claude for Manufacturing plugin, in the reference for its breakdown-diagnosis skill, ranks these free-text close-out notes as its highest-value input and describes them as the most honest record in the plant.